**Walkthrough: replacing a revoked App Attest integration**

A team finds that its macOS note-taking app has been compromised. The app calls the Claude API with App Attest through the beta Claude for Foundation Models Swift package (OS 27 betas). Its registration in the Claude Console, called an app integration, also lists the bundle ID of the iOS version.

**Revoking.** On the App integrations page (`platform.claude.com/keys/app-integrations`), the list shows integrations from every workspace in the organization. The team uses the **Workspace** filter to narrow it and checks the **Workspace** column to be sure of the row. At the end of that row it opens **More actions** (three dots), selects **Revoke** and confirms.

**Consequences.** Both apps lose access, because revocation covers all bundle IDs in the integration. Outstanding tokens are revoked and no device can request another. There is no way to reactivate the integration.

**Rebuilding.** Access is restored with a new integration and an app update:

1. Someone with the admin role in the Claude Console organization, and with the Apple Developer Team ID, clicks **Create app integration** on the same page.
2. They enter a name and pick the workspace to bill. That workspace is fixed for the life of the integration, and App Attest will not work in it if Anthropic Human Review is turned off.
3. They add the Team ID and the bundle IDs, of which up to 32 are accepted.
4. They copy the new `clid_...` client ID from the **Overview** tab.
5. Developers replace the old value passed to `.appAttest(clientID:)`, confirm that each Xcode target has the **App Attest** capability under **Signing & Capabilities**, and release the update.